Someone who used the standalone Claude Science desktop app and wants their earlier work back should go to https://claude.ai/move-claude-science, the page for adding that work to Claude. The step exists because the separate app has closed. What it offered is now reached from inside Claude, by turning on Claude Science there instead of opening a dedicated application.